`.claude/commands/commit-and-pr.md` is a command file in the GitHub repository anthropics/claude-code-action, the home of Claude Code Action, a general-purpose Claude Code action for GitHub pull requests and issues. The file gives Claude an ordered instruction: run the tests, typechecks and format checks first, and only then commit the changes, push them and open a pull request. Its full text reads:

```
Let's commit the changes. Run tests, typechecks, and format checks. Then commit, push, and create a pull request.
```